**How to prepare a CI machine with `claude --init-only`**

Claude Code can run your preparation hooks and quit without talking to Claude. A hook is a handler that Claude Code executes automatically at a lifecycle event, and `Setup` is the event meant for explicitly triggered preparation.

1. **Write the handler as a command hook.** Only hooks of `type: "command"` run on `Setup`. If you register a `type: "mcp_tool"` hook on this event, Claude Code always skips it.

2. **Launch with `--init-only`.** Two groups of hooks run: `Setup` hooks, and `SessionStart` hooks with the `startup` matcher. Claude Code then exits, and no conversation starts.

   ```bash
   claude --init-only
   ```

3. **Verify through a log file.** A successful `--init-only` run prints nothing to the terminal, so an empty console tells you little. Use the form `claude --debug-file <path> --init-only`, with a log file location in place of `<path>`, and look in that log for the Setup and SessionStart hook entries.

   ```bash
   claude --debug-file ./claude-init.log --init-only
   ```

4. **Export variables when a session follows.** `Setup` hooks have access to `CLAUDE_ENV_FILE`, an environment variable holding a file path. Whatever variables the hook writes to that file persist into later Bash commands for the session, as they do for `SessionStart` hooks. This matters for a launch that goes on to a conversation, such as `claude -p --init` with a prompt.

   ```bash
   #!/bin/bash

   if [ -n "$CLAUDE_ENV_FILE" ]; then
     echo 'export NODE_ENV=production' >> "$CLAUDE_ENV_FILE"
   fi

   exit 0
   ```

   Appending with `>>` preserves variables that other hooks set. A hook that runs in PowerShell doesn't have access to `CLAUDE_ENV_FILE`.